Claude Tag can call Google Cloud in two forms: as the federated identity, which holds IAM roles granted to it directly, or as a dedicated service account that the organization created. An admin who chose the second form types the account's email, for example `claude@my-project.iam.gserviceaccount.com`, when connecting the identity, and an admin who chose the first types nothing. Both choices are made in one field of the **Connect a Google Cloud identity** dialog, **Service account to act as (optional)**.